# The 10-minute limit on unanswered mcpdo requests for input

Ten minutes is how long an MCP server's request for user input can wait when a non-interactive mcpdo command in MCP Inspector v2 leaves it pending. During that window the `mcpdod` daemon, which holds connections between commands, retains the request in memory. Answering it ends the wait, and otherwise it expires. The Model Context Protocol term for such a request is an elicitation, and one left waiting this way is described as parked.